**Q: I finally got my first Zoom Video SDK app on Windows to join a session, but I can't hear a thing. Did I miss a step?**

Your audio isn't connected, which is the cause that the Windows troubleshooting guide in the Zoom plugin for Claude gives for having no audio after joining. The fix has two parts. During the join, set the audio connect option to false, so that you connect in the callback instead:

```cpp
context.audioOption.connect = false;  // Connect in callback
```

Then start audio in `onSessionJoin`, the session join callback:

```cpp
void onSessionJoin() override {
    sdk->getAudioHelper()->startAudio();
}
```